A partner at a small advisory practice looks at her week and finds that most of it went to collecting account details, updating client records and chasing paperwork across separate programs. She wants those hours for giving advice.

Claude for Financial Advisors is Anthropic's offering for teams in her position. Anthropic presents it under the headline "Focus on financial advice, not admin" and says that Claude works across the systems an advisory team runs on, so that advisors' time goes to clients.

According to Anthropic, Claude connects to a firm's custodian, portfolio, planning and CRM (customer relationship management) systems, plus the tools the team uses to communicate and sign. A plugin tailors Claude to advisor workflows like client onboarding, meeting preparation and follow-up, portfolio reviews, proposals and compliance reviews, with review steps and audit trails built in.